Before connecting Wolfram Alpha to Claude, a backend developer starts writing a parser for nested fields. His first test response has no such fields, only lines of text under headings.

That is the expected shape. In the Claude Cookbook recipe of April 3, 2024 on the Wolfram Alpha LLM API, written with the Anthropic Python SDK, the tool result is plain text. The recipe's function returns the response body unchanged:

```python
response = requests.get(url, timeout=30)
if response.status_code == 200:
    return response.text
```

The text has labeled sections such as the query, the input or input interpretation, and the result. It also contains extras: unit conversions, image URLs, Wolfram Language code and a link to the Wolfram|Alpha website result. The square root query, for instance, showed `Input:` as `sqrt(1764)`, `Result:` as `42`, and the code `NumberLinePlot[42]`. He can pass the text to Claude as the `wolfram_alpha` tool's result without parsing it.